Price-comparison agents at an electronics marketplace had their outbound network reach tightened after an upgrade, and encryption was added on that path a week later. The team is now going back a version and wants neither a broken rollback nor wide-open sandboxes.

Both changes involve the egress gateway of self-hosted Claude Managed Agents, and they need opposite treatment.

TLS for the egress gateway, if added since the upgrade, has to be undone while the new release is still running. Its rollback steps are in the documentation in the new release's archive. Record what gets undone.

The gateway itself has to stay on. The rollback uses the configuration files from before the upgrade, so if the gateway was turned on later, turn it on in those old files too. Otherwise, sandboxes get their earlier network access back.